**`input_type` in the Voyage `embed` call**

The `input_type` argument of Voyage AI's `embed` method takes two different values in the Claude Cookbook's Python recipe for retrieval-augmented generation (RAG) with Pinecone, published February 18, 2024. The user's question is embedded with `input_type="query"`. The product descriptions stored in the Pinecone index are embedded with `input_type="document"`. Both calls name the same model, voyage-2.

```python
import voyageai

vo = voyageai.Client(api_key=VOYAGE_API_KEY)

# stored product descriptions
res = vo.embed(descriptions_batch, model="voyage-2", input_type="document")

# the user's question
question_embed = vo.embed([USER_QUESTION], model="voyage-2", input_type="query")
```